Analysis and comparison in end-to-end testing are covered by six tool names on one Claude marketplace plugin page. Failures, results and test impact appear in analyze_mabl_failure, analyze_mabl_results and analyze_test_impact. Release readiness appears in check_release_readiness. Versions of flows and of tests appear in compare_mabl_flow_versions and compare_mabl_test_versions. All six are listed among the tools of the mabl MCP server.